**Any downside to writing `serve: true` explicitly?**

*I like configs that spell everything out. For risk detection on self-hosted Claude Managed Agents, should I add `risk_detection.serve: true` for clarity?*

It isn't needed, and it adds startup failures. When the setting is absent, the server offers risk detection whenever it can run it. Once you set `serve: true` yourself, the server doesn't start in any of these cases:

- `retention_age` is under `672h`.
- The settings file has a `mail` section, and only one of `mail.username` and the password is set.
- The server is set up for several tenants.

To switch the feature off, set `risk_detection.serve` to `false`. The matching environment variable is `CMA_RISK_DETECTION__SERVE`, although on Docker Compose and Kubernetes the setting belongs in the settings file.